**Rate limit changes in the Anthropic TypeScript SDK, September 2026**

Workspace rate limits picked up two additions on 2026-09-28, in release 0.129.0 of the Anthropic TypeScript SDK: `include_inherited` and `source`. An earlier release, 0.127.0 of 2026-09-18, had changed how a rate limit's group is described. It marked `group_type` as deprecated and introduced something new that carries a `display_name`, under the name `group`.